**Q: Can I just remove a part of my corporate-legal profile that I no longer use?**

Not by deleting it. One of the guardrails in the `/corporate-legal:customize` skill, part of the corporate-legal plugin in Anthropic's anthropics/claude-for-legal repository, is "Never delete a section." When a user asks to "remove" something from the practice profile, the skill tells Claude to keep that part of the profile and set it to this value instead:

```
[Not configured]
```

Claude is also told to explain what the `[Not configured]` setting means for the plugin's behavior, so the user learns the effect of the removal request on later work.